**How to move code from Claude Haiku 4.5 to Claude Haiku 5.5**

Anthropic warns that code written for Claude Haiku 4.5 can break on Claude Haiku 5.5. These steps cover each change it lists.

1. **Search your requests for settings that can be rejected.** Manual extended thinking (set with `budget_tokens`), `temperature`, `top_p` and `top_k` can each return a 400 error on Claude Haiku 5.5. The same holds for assistant message prefill, in which the request supplies the opening of the assistant's reply.

2. **Replace the old computer tool version.** A request that uses `computer_20250124` returns a 400 error on Claude Haiku 5.5. On the Claude API and Google Cloud, switch to `computer_toolset_20260801`. On Amazon Bedrock, switch to `computer_20251124`.

3. **Check how you read responses.** Adaptive thinking is on by default in Claude Haiku 5.5, so a response can begin with thinking blocks. Code that takes the first block of a response as the answer needs to allow for this. Adaptive thinking works with the effort parameter.

4. **Revisit your token assumptions.** Anthropic says to expect the same text to use more tokens than it did on Claude Haiku 4.5. Review any estimate or limit that you derived from the older model's counts.

The first two items show up as errors, although with different certainty: the settings in step 1 can return a 400, while the tool version in step 2 does return one. The last two change the shape of responses and the token counts.